**A 100x speedup and thread marshaling in .NET wrappers**

A 100x speed advantage over `SetPixel` is what the Zoom plugin's `video-sdk/windows` skill claims for one image manipulation technique in C++/CLI wrappers, and that technique is `LockBits`. The skill, which covers the Zoom Video SDK for Windows, also addresses how .NET wrappers marshal calls between threads. The answer depends on the framework: a WPF app uses the Dispatcher, while a WinForms app uses `InvokeRequired`.